A school district's facilities team has brittle scripts that click fixed spots on screen: one set for a desktop room-booking program, another for a supplier's ordering website. Each layout change breaks them, and the developer wants Claude on Amazon Bedrock to take over.

The `bedrock-runtime` endpoint offers two toolsets for this through the InvokeModel API. Each is enabled by adding an entry of its type to the request's `tools` array:

- Computer use toolset: type `computer_toolset_20260801`, the match for the desktop program
- Browser use toolset: type `browser_toolset_20260801`, the match for the website

Only select models support them, so the developer must check availability for Amazon Bedrock (`bedrock-runtime`) before choosing. One lookup is enough, because both toolsets work on the same models. A model listed for browser use can serve the desktop automation as well.